**Q: I'm building a platform on top of Claude and serve lots of my own customers. Is there a way to tell the API which customer a given request is for?**

Yes. The User Profiles API, documented in the beta API reference on platform.claude.com, exists for this purpose. A platform uses it to register the end customers that it serves, and each registered customer is represented by a user profile. Once a customer has a profile, each request can name who it is for. The endpoints sit under `/v1/user_profiles` and cover creating, listing, getting, updating and deleting profiles, as well as creating an enrollment URL. The reference points newcomers to the User profiles guide to get started.